**Access first, repair second**

When a content scan withholds a plugin, an older version can carry members through until the correction clears. This works for a plugin that is organization-owned and sits in a `manual` marketplace, provided some earlier version has a scan that does not withhold it. The price is a permanent pin, which means your corrected version is not served until someone selects it. Select it only after its scan shows `pass` or `warn`. Both changes are made in the Plugins API by setting `served_version_id`.